**Proving the route-to-SDK path with fake credentials**

An authentication failure can serve as a passing test in Anthropic's copilot-kit-ag-ui finance assistant demo. With a placeholder key such as `ANTHROPIC_API_KEY=sk-ant-test`, posting an AG-UI body to `/api/copilotkit/agent/financial-assistant/run` travels through the AG-UI adapter until Anthropic rejects it with a 401. The `verify` skill in this claude-quickstarts demo counts the rejection as proof that the whole route-to-SDK path works, and it tells Claude to look for it in the server-sent event (SSE) named `RUN_ERROR`.